The scope of Claude for Foundation Models stops at Apple's framework. What this beta Swift package exposes publicly is its conformance as a Foundation Models provider, together with types that configure that provider and report on it. `AuthMode`, `ClaudeModel`, `ClaudeLanguageModel`, `ClaudeServerTool` and `ClaudeServerToolActivity` are among them. It should not be treated as a general-purpose client for the Messages API. Direct access to that API in other languages comes from the Client SDKs.